# Specification: recovery mode for a Messages request builder

**Scope.** This component builds Claude API requests for `claude-sonnet-5-5`, a model with preserved thinking. Recovery mode applies to a conversation that received the 400 error saying a thinking block "is bound to a different conversation". That error comes from the prefix check, which verifies that the content ahead of each thinking block is unchanged.

**R1.** In recovery mode the request body includes:

```json
{
  "thinking": {
    "type": "adaptive",
    "block_binding": {
      "prefix_mismatch_behavior": "drop_block"
    }
  }
}
```

**R2.** The request carries `anthropic-beta: thinking-binding-controls-2026-08-01`. Through an SDK, the builder calls the beta Messages method and passes that beta. An error that goes on requesting the header shows that the header never arrived at the API.

**R3.** Requests that had no `thinking` parameter may gain it under R1. Models with preserved thinking, `claude-sonnet-5-5` among them, think adaptively by default, so the addition alters nothing else.

**R4.** Recovery mode stays on for all subsequent requests in the conversation, because the API retains no record of the setting between requests. The flag is saved with the conversation record, since a stored history keeps its change even after the code is corrected.

**R5.** The caller logs the `input_transformations` array, which lists every block the API dropped. The same invalid blocks will be dropped request after request, while thinking that Claude produced after the change is kept.

**R6.** Recovery mode isn't used when a secret, personal data or injected text was removed from the history, or when the requests turn thinking off. Those cases call for removing the thinking by hand.

**Accepted risk.** Dropping invalid thinking ends the errors, but it can raise cost and affect output quality and latency.